Any receivable balance aged 61 days or more earns a red 🔴 marker in a Business Pulse report, and any balance aged 31 to 60 days earns a yellow 🟡 one. Each flag appears only when the amount in its bucket is nonzero. Amounts aged 0–30 days form the remaining bucket and are listed without a marker. This three-way grouping of accounts receivable is the "AR aging" list under Cash & Finance in the business-pulse output template, which belongs to Anthropic's Small Business plugin.